**Claude for Financial Advisors and the Advisor's Role**

Claude for Financial Advisors is what Anthropic offers to financial advisory teams. Anthropic introduces it under the line "Focus on financial advice, not admin" and presents it as working across the systems an advisory team runs on, so that advisors' time goes to clients.

Several statements that Anthropic publishes on the product's page describe how work is divided between the software and the advisor. One customer names the tasks to be handed off. This customer does not want the firm's CFPs (Certified Financial Planners) spending hours every week on task assignments and on updates to the CRM, the customer relationship management system. The customer calls Claude for Financial Advisors "the first thing I've seen that sits on top of the whole stack and does that work across it, with the compliance controls we need built in."

Mercer Advisors addresses what is not handed off. The firm, which says it builds family offices aligned with client interests, states that Claude helps its teams work across clients' financial lives "while judgment and accountability stay with the advisor."

Dynasty expresses the division as a metaphor with three roles: "Anthropic is the engine, Dynasty is the plane, and the advisor is always the pilot." By Dynasty's account, the result is that advisors get their time back rather than another dashboard.